**Signature headers on organization webhook deliveries**

`webhook-id`, `webhook-timestamp`, and `webhook-signature` are the three headers on every delivery from organization webhooks, a beta feature of the Claude API in which Anthropic sends events about your organization to a URL that you register. The headers come from the Standard Webhooks specification, which these deliveries follow. A receiver checks the signature against the endpoint's signing secret, a value with the `whsec_` prefix, before it trusts the event. Any Standard Webhooks library can perform the check.